Picture a weather-lookup custom tool in Claude Managed Agents. The agent has called it, the application has the forecast in hand, and the session is idle with `stop_reason: requires_action` because it is blocked until the answer arrives. To hand the forecast over, the application makes a request to `POST /v1/sessions/{id}/events` for that session. The event type that provides the result of a custom tool call is `user.custom_tool_result`.